The Claude Community Ambassadors program, which Anthropic runs for people who lead the Claude community in their city, doesn't include direct payment. Its benefits include event sponsorship, API credits, networking, swag and recognition. Anthropic provides the event sponsorship, API credits, swag and resources at no cost to the Ambassador.